A team whose brand is already defined in code can have Claude import its colors, type styles, spacing, corner radii, fonts, logos and docs into a design system, through a process designed not to change the repository. Claude first asks which repository and what should come in, and pointing it to the interface code folder cuts down the reading. The card for this on a new design system's page is Sync from GitHub. It belongs to the design systems beta on Pro, Max, Ultra, Team and Enterprise plans, which the Free plan lacks.